**The pencil icon in Claude Console billing settings**

In the Claude Console, Settings > Billing shows a pencil icon to the right of the current card number. Self-serve Claude API customers in usage tiers 1-4 click this icon to update their payment method, which is also how they change their billing address. The two go together because the billing address on these accounts is tied to the payment method.